**The chat page at `http://localhost:8787`**

A browser chat that talks to your running Claude Code session becomes available at `http://localhost:8787` once the demo channel is enabled, and its server comes up on its own. Two actions lead there. Inside Claude Code, enter `/plugin install fakechat@claude-plugins-official` to add the plugin. After quitting, relaunch from the shell and name that plugin in the `--channels` flag:

```bash
claude --channels plugin:fakechat@claude-plugins-official
```

The channel being run is fakechat, a Bun-based plugin in the research preview of Claude Code channels.